**`DescribeSecret` and `GetSecretValue` for Claude apps gateway on EKS**

`DescribeSecret` and `GetSecretValue` are the two AWS Secrets Manager actions in the secrets policy of the Claude apps gateway AWS example. When gateway pods on Amazon EKS mount their secrets through the Secrets Store CSI driver's AWS provider, the policy must grant both. The provider calls `DescribeSecret` when it reconciles rotated secrets. A grant limited to `GetSecretValue` looks correct at first, because the secrets mount on the first deploy, but it then stops picking up rotations.